"Claude Code for State and Local Governments" is an Anthropic webinar available on demand, recorded as a live, demo-first session. Its subject is how SLED (state, local and education) IT and digital services teams are using Claude Code, Anthropic's agentic coding tool. Two uses are covered. The first is understanding legacy systems and changing them safely. The second is shipping new constituent-facing services, which Anthropic says these teams do "in days instead of quarters." The featured speakers are Michael Lai (Public Sector GTM) and Lizzie Alvarado Ford (Applied AI), both of Anthropic.